**An Illustrative Week with Claude Tag in One Slack Channel**

Claude Tag is Anthropic's product that brings Claude into Slack as @Claude. This invented week shows how several capabilities Anthropic describes could play out in a single channel.

**Monday.** The team holds its standup in the channel. Afterward, an engineer hands @Claude a complex task. Claude Tag can run tasks that take days, so the engineer moves on to other projects while Claude works.

**Tuesday.** Claude returns to ask for input on the task. During long work it may follow up, request input or come back once it is done.

**Wednesday.** A deploy goes live, and @Claude posts to say so without anyone having asked. It also resurfaces a thread that went quiet. Anthropic lists both as examples of Claude acting instead of waiting to be asked.

**Thursday.** A teammate refers to something from Monday's standup, and nobody has to repeat it. Claude Tag has memory across threads and days within a channel, and its context can draw on previous conversations and on channel-scoped memory, meaning memory tied to that channel. Later, a decision comes up that needs the team lead's call, and Claude tags the lead.

**Friday.** Claude comes back with the finished task. A colleague who had no part in the original request reads the result and extends it. Claude Tag functions as a shared resource: it surfaces what matters to the entire channel, not just the person who asked, and everyone can see the work and build on it.